To see which Sign in with Claude (beta) links to users' accounts are active, someone with the Admin role opens the app from the OAuth apps page of the Claude Console. Rows typed `individual` are sign-in connections, and they show no user name. These rows sit among active connections of all other types in the section called **Linked customers**, found on the **Overview** tab.